Runners write to a marathon registration platform about bib transfers, refunds and broken logins, and every message becomes a Zendesk ticket. A newly hired engineer has been asked to get each one to the right team automatically using Claude, and he wants to know the order of events.

Zendesk is an example of the support ticket system in a push-based Claude ticket routing setup, meaning a setup in which the ticket system triggers your code. The sequence has three steps:

1. Zendesk sends a webhook event to your routing service.
2. The routing service classifies the ticket's intent with the Claude-based script.
3. The routing service routes the ticket.

For the engineer, this means wrapping the classification script in a service and exposing a public endpoint for the webhook event. The approach is more web-scalable than pulling tickets from the system on a schedule.